Months after deploying Claude Desktop across her retail chain's head office, Ingrid sits down at her own company-managed laptop to draft new inference settings for a second department. The values appear on screen, but she cannot edit any of them.

Her laptop's managed profile explains it. When a managed profile on the device sets any key other than app-behavior keys, Claude Desktop's in-app configuration window for third-party inference opens in read-only mode and shows the deployed values. Ingrid can use it to see what her organization deployed to that laptop, but it is the wrong place to write something new. New configurations should be authored from a device without such a profile, so she moves to a spare machine that has none and builds the department's configuration there.